Analysts using a logistics chat tool have Claude build a shipping workbook, leave for a meeting, and return with follow-up questions. The developer wants to store a handle to the workspace where that work ran, and to know when it lapses. Their current guess is a timer hard-coded in the app.

The Claude Messages API response supplies both values. Agent Skills, which are folders of instructions, scripts and resources, run through the code execution tool in a container, and the response includes a `container` object describing it. That object carries the container's `id` and its `expires_at` timestamp. In the Anthropic Python SDK:

```python
print(response.container.id)
print(response.container.expires_at)
```

The logistics tool can save both with the conversation record. The `id` goes into the `container` parameter of a later request, next to the Skills list, to reuse the same container. The `expires_at` value replaces the guessed timer.